When planning rate limit usage for a Claude API application, count the summary call as well as the conversation calls. A summary that is written while the user keeps chatting comes from a separate request, and that request draws on the rate limits just as a normal one does. It also overlaps with the conversation, which leaves the application with two open requests until the summary returns. Both effects come with background compaction, the beta feature also known as async compaction.